**Filling in an issuer entry from a decoded token**

Decode a token from your identity provider and look at two claims. Whatever `iss` says is the exact value for `issuer_url` in the settings file of a self-hosted Claude Managed Agents server. The value of `aud`, such as the API identifier you registered, belongs in the list `audiences: [api://cma-server]`. Both fields sit in the provider's entry under `auth.issuers`. That entry also needs a log label like `okta`, which goes in `name`. Settle on the label early, because the server stores it within the creator of every resource and it should stay fixed after resources have been created.